**`user.message` at or over the budget**

`user.message` starts new work, so Claude Managed Agents (beta) rejects it while a session is at or over its budget, the hard spend cap. The response is a 400 error that names the events still accepted, and any other work-starting event gets the same treatment. The accepted list has four entries, each settling work already in progress: `user.tool_confirmation`, `user.tool_result`, `user.custom_tool_result` and `user.interrupt`.